A developer building a recipe-planning assistant on Claude Managed Agents (beta) has run hundreds of test conversations. He assumed that each one would vanish once it went quiet, so he wrote no cleanup code.

That assumption is wrong. In Managed Agents, a session is a stateful resource, and its transcript persists until you delete it. Old test runs stay around unless he removes them, so deleting sessions he no longer wants belongs in his routine.

He should also know how the product relates to zero data retention (ZDR). Claude Managed Agents is not eligible for ZDR, with a single exception: self-hosted Managed Agents under Legacy ZDR. Moving tool execution into a self-hosted sandbox does not qualify on its own, because the exception also requires Legacy ZDR.